A quiz publisher tuned its question-writing prompts on Claude Opus 4.7 and would rather keep that model for a run of half a million trivia questions. Delivery can wait, and the developer wants the cheapest way to run the job plus prices for the alternatives already tested.

The Batch API handles large request volumes asynchronously for half the standard input and output price. Claude Opus 4.7 costs $2.50 input and $12.50 output per million tokens in batch, and so do Claude Opus 5, 4.8, 4.6 and 4.5. Moving among those five versions leaves the per-token rate unchanged.

Claude Sonnet 4.6 is cheaper at $1.50 and $7.50. Claude Fable 5.1 and Fable 5 cost $5 and $25, as do Claude Mythos 5.1 and Mythos 5, which have limited availability for organizations verified through Anthropic's verification programs.